**Before writing my Anthropic federation rule I decoded the projected token file in my AKS pod. Can I build the rule from those claims?**

Not on the Entra Workload Identity path: that is the wrong token. The rule evaluates the Microsoft Entra token returned by the `client_credentials` exchange, not the file at `AZURE_FEDERATED_TOKEN_FILE`. From inside a pod labeled `azure.workload.identity/use: "true"`, fetch the Entra token and decode it. Its claims have the same shape as a managed identity token:

```json
{
  "iss": "https://login.microsoftonline.com/<TENANT_ID>/v2.0",
  "sub": "9f8e7d6c-1a2b-3c4d-5e6f-...",
  "aud": "<APP_ID>",
  "oid": "9f8e7d6c-1a2b-3c4d-5e6f-...",
  "tid": "<TENANT_ID>",
  "azp": "<IDENTITY_CLIENT_ID>",
  "ver": "2.0",
  "exp": 1775527120
}
```

`tid` is your tenant ID, and `<APP_ID>` is the client ID of the app registration representing the Claude API audience. Write the Workload Identity Federation rule against these values.